**Troubleshooting: getting 300,000-token outputs from a Message Batch in Go**

*Situation.* You submit asynchronous jobs through the Message Batches API with the Claude Go SDK and want a higher ceiling on `max_tokens`. The beta `output-300k-2026-03-24` lifts that cap to 300,000 for batches on supported models, but your attempt to use it is not working. Go through these checks.

**Which model do the requests name?** This beta does not support Claude Opus 5.6 or Claude Sonnet 5.6. A request with `Model: "claude-opus-5-6"` cannot get the 300,000 cap from it, however the Go code is arranged.

**Which service receives the call?** `client.Messages.Batches` is the non-beta path. A batch that relies on a beta feature belongs on `client.Beta.Messages.Batches`, where every batch type has a `Beta` twin.

**Where is the beta named?** The `Betas` field, typed `[]anthropic.AnthropicBeta`, lives on `BetaMessageBatchNewParams`, the struct describing the whole batch:

```go
params := anthropic.BetaMessageBatchNewParams{
    Betas: []anthropic.AnthropicBeta{"output-300k-2026-03-24"},
    // add the batch's requests here
}
```

**Are the messages still the old type?** Code ported from a non-beta batch builds `[]anthropic.MessageParam`. Inside `BetaMessageBatchNewParamsRequestParams`, `Messages` holds `BetaMessageParam` values, so convert those as well.

**Did the later stages get ported?** Wrap each request in `BetaMessageBatchNewParamsRequest`, poll with `BetaMessageBatchGetParams`, fetch results with `BetaMessageBatchResultsParams`, and match successes against `BetaMessageBatchSucceededResult` in the type switch over results.